**Thinking configuration beyond the on switch**

Thinking configuration in the Claude API includes two things besides the choice of a value for the `thinking` field. Display defaults set what a thinking block shows when `display` is left out, and they vary by model; many models use `"omitted"`, giving a signature with no text. Limits are the second item: requests that use thinking are subject to a set of them. Setting `display` to `"summarized"` asks for summary text in place of the model's default.